Moving an integration between versions of the Claude API calls for the migration guide written for the version in question. The addresses of those guides are collected in one place, with a URL given for each version. That place is the Claude API's versioning page, titled API versions and found at `https://platform.claude.com/docs/en/api/versioning.md`.